**What's a quick way to tell whether the Zoom Windows SDK is calling my authentication listener at all?**

Print something from inside the callback. The Windows authentication guide in the Zoom plugin, a partner-built Claude plugin in Anthropic's knowledge-work-plugins repository, suggests adding an obvious line to `onAuthenticationReturn`, the listener method that receives the authentication result:

```cpp
void onAuthenticationReturn(AuthResult ret) override {
    std::cout << "CALLBACK FIRED! Result: " << ret << std::endl;  // Does this print?
}
```

Run the app and watch the console. The guide's conclusion is that if "CALLBACK FIRED!" never appears, the app is not processing Windows messages. When the line does appear, it also shows the `AuthResult` value that the SDK returned.